A support ticket classifier inserts the current date into a field's `description` in its large JSON schema. The developer notices added delay on requests after each edit, although no field name or type has changed.

The classifier uses JSON outputs, the part of structured outputs that makes Claude's response follow a JSON schema. The Claude API compiles that schema before Claude runs, and for a large schema this step can add latency. Any change to the schema triggers compilation, and an edit to a `description` counts as a change.

She can avoid those changes by keeping the schema text fixed and moving the date into her prompt. She should still allow for the delay now and then, because compilation can happen again even when the schema is identical to one sent earlier.